An engineering lead at an online fitness company is tired of bug reports that take three rounds of follow-up questions. His team embeds live classes with Zoom's Video SDK, and he wants a fixed order of questions for every report.

The Video SDK triage intake reference in the Zoom plugin for Claude supplies such an order. It is written for reports that arrive without enough context, and it gathers information in five numbered steps:

1. Platform and UI choice
2. Session basics
3. Auth (signature/JWT)
4. Symptom bucket, meaning the category that the problem falls into
5. Logs plus a minimal repro, meaning minimal steps that reproduce the problem

He can lay out the team's report form with these five headings, so that each report runs from the platform in use through to logs and reproduction steps.